**Q:** Claude Desktop SSH, resumed a session, got "This session can only continue on Amazon Bedrock." It resumed fine before. What do I look at?

**A:** Three things have to keep meeting the conditions for resuming: your device (the computer running Claude Desktop), the SSH host, and the session file. Check all three, because it may be that one of them no longer qualifies. The longer form of this error reads `Claude Code wasn't started, because this session can only continue on Amazon Bedrock.`

A shorter message, `Couldn't resume that session.`, sends you to the same place. If that one appears in a Claude Desktop SSH remote session, review the conditions for resuming as well.